Claude Cowork has a second role at T. Rowe Price beyond research: multi-step processes. Teams at the global investment management firm work with it on knowledge-intensive tasks where consistency and oversight matter. T. Rowe Price and Anthropic listed multi-step processes as one of three areas of Claude use in the firm's investment process, alongside research and tool building, in their announcement of September 10, 2026.